# Decision Guide: How Much Salesforce Access Should Claude Tag Get?

Four decisions shape what the Salesforce connector for Claude Tag can do, and they are made in different places.

**Should Claude read only, or also write?** Once connected, Claude can read accounts, contacts, opportunities, and cases in any channel where the connector is on. Updating CRM records is possible only if you grant write access. Read-only is the recommended place to begin.

**Which objects and fields are in scope?** This is decided in Salesforce. The Salesforce app that Claude connects through runs as a dedicated integration user, and you assign that user a Permission Set scoped to the objects and fields Claude should reach. A team that wants Claude to answer questions about deals and their accounts would scope the Permission Set to those objects.

**Where should the connector be on?** Timing matters for this one. When you add the first credential for a service such as Salesforce from the **Claude's connectors** tab, it becomes active in every workspace and channel the moment it is saved. If that suits you, save it. If you want narrower reach, deal with where the connector applies before saving, not afterward.

**Do you need to enter scopes?** The connect form has an optional **Scopes** field on its **Advanced** tab. Fill it in only when your Salesforce app requires specific scopes, and otherwise leave it empty. Object and field limits belong in the integration user's Permission Set.